Priya builds the backend for a small mobile app on Appwrite, and she does most of her coding in Claude Code. She wants Appwrite tooling inside that same session, both for writing code against the SDK and for deploying.

The Appwrite plugin is aimed at this. It is listed in the Claude plugin marketplace at https://claude.com/marketplace/plugins/appwrite, and its listing describes it as "Appwrite tools for Claude Code." According to that listing, the plugin bundles three kinds of tools:

- SDK skills
- Appwrite MCP servers, among them the hosted Appwrite MCP server
- deployment commands

All three come in one plugin, so Priya has a single item to install for Claude Code. She opens the Appwrite listing on claude.com, which offers an install option and a "View source" link to the plugin source.